A retired teacher has no wish to send alerts of her own. She would like to look through alert feeds that are open to everyone, sign up for a few, and drop them later if they become noisy.

The Vybit Notifications plugin, which connects Claude to the Vybit notification platform, can browse and subscribe to public vybits, a vybit being a notification endpoint. Seven of its tools concern this. Two are for public vybits: `vybits_browse_public` and `vybit_get_public`. Five are for subscriptions: `subscription_create`, `subscriptions_list`, `subscription_get`, `subscription_update` and `subscription_delete`. The spelling varies in a way that matters when copying names: `vybits_browse_public` and `subscriptions_list` use plurals, while the other five begin with the singular `vybit` or `subscription`. Signing up and dropping a feed line up with the create and delete names in that set.